**Q: We keep getting bitten by someone's shell `AWS_REGION` leaking into `make` in our fork of the long-horizon coding agent demo. What's the recommended fix?**

The leak happens because the Makefile's `AWS_REGION ?= <TARGET_REGION>` yields to an exported shell variable. LEARNINGS.md in Anthropic's archived riv2025-long-horizon-coding-agent-demo repository recommends three steps:

1. Remove `export AWS_REGION` from the Makefile's top level, since it re-exports a possibly wrong value into every subprocess.
2. Hold the target region in a separate, non-exported internal variable such as `CF_REGION`, and pass it explicitly only where needed.
3. Document in the README that deployers must run `unset AWS_REGION` or override it on every `make` invocation.

An explicit override looks like this:

```bash
make deploy-infra AWS_REGION=<REGION>
```